A test case for Claude can keep its input and its expected result together in one Python dictionary, with the expected result stored as a string:

```python
{"animal_statement": "The animal is a snake.", "golden_answer": "0"}
```

Several such dictionaries in a list make up the eval dataset, though a jsonl or csv file might hold the same data in practice. "Building evals", published in the Claude Cookbook on March 3, 2024, defines its code-graded example this way, in a list named `eval`.